**Q: If something strips my project's CLAUDE.md out of the context, Claude Code's default mode falls back to AGENTS.md and tells me so in the transcript, correct?**

No on both points. In `claude-md-or-agents-md`, the default mode of the built-in agents-md mod, the `prompt.context` hook adds nothing when the project has a `CLAUDE.md` of its own. It looks first among the instruction files it was handed, and otherwise walks `$.fs.ancestors`, so a `CLAUDE.md` that the engine loaded and then withheld still counts.

When the mod does load `AGENTS.md`, nothing appears in the transcript. It writes to the debug log through `$.ui.log` with `to: "debug"`:

```
no CLAUDE.md found; AGENTS.md loaded: <paths>
```

That line is written once, and again after a move to another project root.